Opus support for the browser use tool, which lets Claude act on webpages in a browser that your application runs, depends on version and platform. Claude Opus 5.5, Claude Opus 5, and Claude Opus 4.8 are listed through the Messages API on Amazon Bedrock (bedrock-runtime), Claude Platform on AWS, and Microsoft Foundry (hosted on Azure). Claude Opus 5.6 is the exception: bedrock-runtime and Claude Platform on AWS list it, and the Azure-hosted Foundry option does not.